Can a one-letter typo in the displayed name be fixed quietly? The developer of a laundromat loyalty app spotted it on the screen where customers approve their Claude-account login, weeks after launch.

The fix counts as a change. On a live OAuth app for Sign in with Claude (a beta service), a new name, logo, or homepage saves at once in the Claude Console and sends the app back to review. So does a new redirect URI, unless the domain rules exempt it. During the review, people can usually still sign in, but they see the homepage's hostname in place of the app's name and logo. Customers would see something like `example.com` until it ends. Organizations that Anthropic invoices are an exception, as their changes need no review.